A consultant building a client-research assistant has four finished lookup functions in one Python file and needs to hand them to her agent as a group. The Python Claude Agent SDK provides `create_sdk_mcp_server()` for this step. It bundles `@tool`-decorated async functions into a server object, and that object is what goes into the `mcp_servers` option of `ClaudeAgentOptions`. Anthropic's agent-sdk-workshop guided demo calls `create_sdk_mcp_server()` at the bottom of `tools.py`, below the tool definitions, and registers the bundle under the name `"research"`:

```python
mcp_servers={"research": research_server},
allowed_tools=["mcp__research__search_company_news"],
```

The consultant follows the same order: define each tool with `@tool`, bundle them, pass the bundle to `mcp_servers`, and list each tool's full name in `allowed_tools`. The SDK then runs the bundled functions in her application's own process.